# Arguments of the `anthropic_beta_claude_tag_slack_channel` resource

The Anthropic Terraform provider, installed from the source address `anthropics/anthropic`, is public beta software. Among its resources is `anthropic_beta_claude_tag_slack_channel`, which represents one Slack channel set up for Claude Tag. Its documentation describes it as the channel with the settings it stores or, with `include_inherited`, the settings that apply in it.

Two arguments are required. `slack` identifies the channel by Slack's own identifiers, `channel_id` and `workspace_id`. `settings` holds the channel's own settings. The documented example uses sample IDs:

```terraform
resource "anthropic_beta_claude_tag_slack_channel" "example_beta_claude_tag_slack_channel" {
  slack = {
    channel_id   = "C0456EFGH"
    workspace_id = "T0123ABCD"
  }
  settings = {
    enabled      = true
    instructions = "Keep replies short."
  }
}
```

Two constraints apply to `slack`. The workspace it names has to be one the organization owns. The argument also has no in-place update, so any edit to it replaces the resource, which means Terraform destroys it and creates it again.

The optional `betas` argument, a list of strings, behaves differently. Its values are sent in the `anthropic-beta` header. They are added to whatever the provider's own `betas` list contains and to `experimental-claude-tag-2026-10-21`, a value that is always sent. When this list is the only thing that changes, Terraform updates the resource in place. Should the API stop accepting one of the values, the remedy is to correct the list and then run:

```
terraform apply -refresh=false
```